**Q: Our CFO wants concrete numbers. What do efficiency and quality targets for an AI pilot look like?**

Anthropic's Enterprise AI Transformation Guide offers illustrative examples of both. Efficiency measures document time saved and productivity improvements, such as reducing contract review time from 2 hours to 30 minutes or enabling customer service agents to handle 13.8% more inquiries per hour. Quality metrics ensure that AI outputs meet organizational standards. Sample measures include 95% accuracy in data extraction, error rates below 5%, or first-pass approval rates for AI-generated content. The guide gives these figures as examples of what such metrics look like, and it advises setting concrete metrics that stakeholders understand and accept before the pilot launches.